# Worked Example: When an srt-proxy Verdict Does Not Forward the Request

In `srt-proxy`, the standalone HTTP proxy of Anthropic's Sandbox Runtime, a separate decider process answers each request with a verdict. The cases below use decider protocol version 1 and a request with id 7.

**Case 1: header sets on plain HTTP.** The request is plain HTTP, `--plaintext-header-set` is off, and the decider replies:

```json
{"t":"verdict","id":7,"action":"allow","setHeaders":{"x-tenant":["a"]}}
```

The client receives 403 with `X-Deny-Reason: plaintext_header_set`.

**Case 2: a body on a GET.** The request is a `GET` that has a body, and the decider asks to see it:

```json
{"t":"verdict","id":7,"action":"need_body","max":1048576}
```

The result is 403 `bodyless_method_body`, and the same holds for `HEAD` and `OPTIONS`.

**Case 3: a slow decider.** An allow arrives after 6 seconds. The proxy's single timer gives each verdict 5 seconds, so the client has already been answered 503 `decider_unavailable`, and the late verdict is dropped without effect. Once id 7 is more than 4096 below the newest id, the proxy forgets it and drops late messages for it.

**Case 4: an oversized verdict.** The decider denies with a 2 KiB reason. A reason is limited to 1 KiB, so this verdict breaks the protocol. The same follows from a `removeHeaders` of more than 190 names or 64 KiB, or from a `setHeaders` past the limits that apply to requests, including 190 header values and 64 KiB of names and values. These sizes are UTF-8 bytes.

**Case 5: a tunnel that stays opaque.** A CONNECT that would not be TLS-terminated is refused with 403 `opaque_tunnel`, because proxy-only mode refuses opaque tunnels.